Wen runs Claude Code self-hosted runners for several teams. Machine-learning sessions should land on bigger machines, but the script that starts runners can't tell one session from another.

Claude Code 2.1.328 (November 19, 2026) added two options that work together for this. `--metadata key=value` on `claude --environment` labels a session for the `spawn-runner` hook. `--hook-label` on `claude self-hosted-runner orchestrator` hands chosen session labels to that same hook.

Whoever starts the session with `claude --environment` adds a label in `key=value` form, for example:

```
--metadata team=ml
```

Wen then uses `--hook-label` on the orchestrator command to choose which session labels get handed over. His `spawn-runner` hook can use the label to pick a machine. The `team=ml` pair is his own choice of key and value.